Priya runs platform engineering for a logistics company whose developers all use Claude Code. Old conversation logs are supposed to be cleared from laptops after a set number of days, and her current check is a shell script that lists file dates on a handful of machines.

Claude Code already reports this through its OpenTelemetry export. The retention cleanup sweep deletes session transcripts and other application data older than the `cleanupPeriodDays` setting, and each run of that sweep logs one `claude_code.retention_sweep` event (its `event.name` is `"retention_sweep"`). The event needs Claude Code v2.1.227 or later. As with every Claude Code OTel event, it travels only to the telemetry backend Priya configures, so she has to turn on log export first:

```bash
export CLAUDE_CODE_ENABLE_TELEMETRY=1
export OTEL_LOGS_EXPORTER=otlp
export OTEL_EXPORTER_OTLP_PROTOCOL=grpc
export OTEL_EXPORTER_OTLP_ENDPOINT=http://localhost:4317
```